Not every Plugins API write is blocked when a Claude Enterprise organization's customer-managed encryption key becomes unavailable. Creating plugins, creating versions, and changing the served version are rejected with `cmek_key_disabled` or `cmek_key_network_blocked`. Reading, setting, and removing the controls over who can use an organization-owned plugin carry on as usual, both at the organization level and for a single group. Those controls are called installation settings.